**`--from=cronjob/mcp-tunnel-cert-renew`**

This `kubectl create job` option builds a one-off Job from the renewal CronJob of a Claude Enterprise MCP tunnel installed with Helm. Use it when the setup component issues the server certificate. The sequence creates the Job, waits up to 120 seconds, prints its log, and removes it:

```bash
kubectl -n mcp-tunnel create job renew-now --from=cronjob/mcp-tunnel-cert-renew
kubectl -n mcp-tunnel wait --for=condition=complete job/renew-now --timeout=120s
kubectl -n mcp-tunnel logs job/renew-now
kubectl -n mcp-tunnel delete job renew-now
```

To put the new certificate in use, delete each pod still in `Init` so it restarts. An install with another name uses that name wherever `mcp-tunnel` appears.